**When PHI must stay out of Cowork and Claude Code**

Protected health information (PHI) can't be used with a product that the Business Associate Agreement (BAA) doesn't cover, even if the product is available. Consider a Claude Enterprise organization that has enabled HIPAA but whose Primary Owner hasn't yet applied the HIPAA configuration to the local modes, meaning Cowork in Claude Desktop and Claude Code in the terminal or Desktop's Code tab. At that stage Cowork is usable but uncovered, and Claude Code is the same, with one exception. The setting that brings Claude Code under the BAA at this stage, offered only to qualified accounts, is zero data retention (ZDR).